**Message threads keep one model, so client-side fallback conflicts with them**

A message thread, selected by `thread` on a Claude API request, stays on a single model. The SDKs' client-side refusal fallback middleware (beta) swaps `model` for its retry but leaves `thread` in place. If the refused call was a continue request on a thread, the retry fails with `thread_fingerprint_mismatch`. There are two things to do: send your requests without `thread`, and turn off the thread in the tool runner, which uses one by default.